**Just confirming: updating one Information Barrier policy in the Zoom Accounts API is a PATCH on the policy's own path?**

Correct. A single policy lives at `/information_barriers/policies/{policyId}`, and `PATCH` on that path updates it under the operation ID `InformationBarriersUpdate`. Two more methods share the path: `GET` retrieves the Information Barrier policy by ID (`InformationBarriersGet`), and `DELETE` removes it (`InformationBarriersDelete`).

```
GET    /information_barriers/policies/{policyId}
PATCH  /information_barriers/policies/{policyId}
DELETE /information_barriers/policies/{policyId}
```

All three are relative to the base URL `https://api.zoom.us/v2`. They come from the Information Barriers tag in the Accounts reference of the Zoom plugin's rest-api skill, in Anthropic's knowledge-work-plugins repository, which lists no `PUT` method for this path.